A developer at a farm-equipment telemetry company wanted a quick smoke test that prints five names from the team's Anthropic organization. He passed `limit=5`, ran the loop, and watched the whole roster scroll by.

Nothing is broken. With the Python SDK, iterating over the Admin API's list calls for users, invites, workspace members and API keys automatically fetches more pages as needed. The `limit` argument sets the page size, meaning how many records come back per page. It does not cap the total. To stop early, the code has to leave the loop itself:

```python
client = anthropic.Anthropic()

users = client.organization.users.list(limit=5)

for count, user in enumerate(users, start=1):
    print(user.email)
    if count == 5:
        break
```

The same behavior applies to `client.organization.invites.list`, `client.organization.workspaces.members.list` and `client.organization.api_keys.list`. A full export needs only a plain `for` loop and no hand-written paging.